Lena consults for several clients and uses one Claude Code plugin everywhere. She wants it tough on a production codebase and relaxed on a throwaway prototype, without editing the script each time.

Dynamic hook configuration, described in the plugin-dev toolkit's "Advanced Hook Use Cases" reference (hook-development skill), moves that choice into a file in each project. The hook script enters the project directory, looks for `.claude-hooks-config.json` and reads `strict_mode` with jq:

```bash
#!/bin/bash
cd "$CLAUDE_PROJECT_DIR" || exit 1

# Read project-specific config
if [ -f ".claude-hooks-config.json" ]; then
  strict_mode=$(jq -r '.strict_mode' .claude-hooks-config.json)

  if [ "$strict_mode" = "true" ]; then
    # Apply strict validation
    # ...
  else
    # Apply lenient validation
    # ...
  fi
fi
```

A value of `true` selects strict validation, and anything else selects lenient validation. The example config holds three keys:

```json
{
  "strict_mode": true,
  "allowed_commands": ["ls", "pwd", "grep"],
  "forbidden_paths": ["/etc", "/sys"]
}
```